**Q: What do I need set up before using the Commit Commands plugin?**

The requirements for Commit Commands, the git workflow plugin in the Claude marketplace, come to three items. Git must be installed and configured. Your repository needs a remote origin configured. And for creating pull requests, the GitHub CLI, known by its command name `gh`, must be authenticated. The `gh` condition is tied specifically to pull request creation, which is part of what `/commit-push-pr` does, while the Git and remote origin requirements are stated for the plugin in general.